A junior stock analyst has been handed an unfamiliar company and asked for a first view by the afternoon. He needs what other analysts expect, how the business has performed, how the shares have moved and what the wider economy implies, all pulled into one argument.

The Equity Research workflow of the LSEG plugin for Claude produces that kind of document. Its listing says it generates a research snapshot from four inputs: IBES consensus estimates, historical fundamentals, price performance and macro context. The workflow combines them into an investment thesis, so the output is a single view built from the four. Equity Research is one of two workflows in the plugin's Equities & Derivatives group, alongside Option Volatility. The plugin is designed for analysts and others with active LSEG data entitlements.